The Model Context Protocol (MCP) is what allows Claude Code to connect to external services. The connection runs through MCP servers: Claude Code's MCP client talks to a server, and the server calls the outside service. Each MCP server can provide three kinds of things, namely tools, prompts, and resources, and all three extend what Claude can do.